**A bulk edit that succeeds on all but two rules**

Halfway through a batch job, an agricultural equipment maker's script crashes. It had listed forty of Claude's network rules without trouble and was tightening each one, until one edit came back as `400` with `domain_read_only`. Trying to delete and recreate that rule produced the same error.

The script manages domain entries, the allow and block rules of a Bundle, with the Claude Tag API (beta, Claude Enterprise organizations only). Every entry in a response has a Boolean `read_only` field, spelled `readOnly` in Java and PHP and `ReadOnly` in C# and Go. When it is `true`, the API can read the entry, but both an update and a delete return `400` with `domain_read_only`. Such entries have a setting that the API can't set. The script should check `read_only` on each listed entry, skip the write when it is `true`, and report the entry's `id`.